**Feature tour: Claude Desktop v1.24012.0 (2026-07-21), by role**

This release added features for mobile developers, for people running Cowork tasks, and for users on third-party (3P) deployments.

**For an iOS developer in Code.** Claude Code became able to build an iOS app, start the simulator and check the result, all inside one session. When the agent launched an app in the simulator, the session titlebar showed an iOS Simulator button that reopened the pane with a single click. Visual feedback got a tool of its own in the Code composer: clicking a staged image and opening the pencil allowed drawing on the screenshot with pen, shapes, text and colors before sending.

**For someone running Cowork tasks.** Two slash commands, `/usage` and `/cost`, were added. They brought up an inline card listing plan limits and the usage of the session, and the model received nothing when they ran. Cloud Cowork tasks also got revised folder access prompts, which noted that the files Claude uses leave the device and are processed on Anthropic's servers.

**For a Microsoft 365 user on a 3P deployment.** New Teams tools could send a message to a chat, channel or thread, create a chat, and @mention people. Reply drafts in Outlook could carry a formatted body.

| Need | Where | Feature |
|---|---|---|
| Verify an iOS build | Code | iOS Simulator support |
| Mark up a screenshot | Code composer | Pencil on a staged image |
| See plan limits and session usage | Cowork task | `/usage`, `/cost` |
| Post to Teams | 3P deployments | Microsoft 365 Teams tools |